**Linking a Cowork tool approval to its result**

Cowork reports a tool call's permission decision and its completed execution as separate OpenTelemetry events: `tool_decision` for the decision and `tool_result` for the execution. An admin on a Team or Enterprise plan who wants to know how a finished call was approved can join the two, because events for the same call carry an identical value that is unique to that call. The attribute to join on is `tool_use_id`.